**How do `tools` and `disallowedTools` combine for a subagent?**

*Claude Code subagent definition has both fields. Which wins?*

`disallowedTools` wins. For a subagent that isn't a fork (a fork inherits the parent conversation), Claude Code resolves the four cases like this:

- **Neither field set:** the subagent inherits every tool available to subagents.
- **Only `tools`:** it gets the tools you listed. If `memory` is enabled, it also gets Read, Write and Edit.
- **Only `disallowedTools`:** it can't use the tools you listed.
- **Both:** `disallowedTools` takes precedence, so a tool named in both lists is removed.

The outcome is always limited to tools available to subagents. One exception to your lists is `SubagentHandback`, which most non-fork subagents receive regardless in auto mode on v2.1.271 or later.